**Trading a Zoom authorization code for a token**

After Zoom redirects a user back to an app with a code, the app still needs a token before it can call the API. It gets one by POSTing to `https://zoom.us/oauth/token`, identifying itself with its client ID and client secret joined by a colon and base64-encoded in a Basic `Authorization` header. The content type is `application/x-www-form-urlencoded`, and the form body names the code and the callback address:

```
grant_type=authorization_code&code=AUTH_CODE&redirect_uri=https://yourapp.com/callback
```

This is the code exchange step of Zoom User OAuth, documented in the authentication-flows guide of the partner-built Zoom plugin in Anthropic's knowledge-work-plugins repository.